Zip upload is the way custom Agent Skills get into claude.ai. A custom Skill is a package you author, with a `SKILL.md` file plus any scripts or reference files, and on claude.ai you submit it as a zip file. Two requirements apply. Your plan must be Pro, Max, Ultra, Team or Enterprise, and code execution must be enabled.